Reselling Claude API access to a company calls for one explicit field when you create that company's user profile, the record that attributes its traffic. The default covers only end customers who use your product, who are classed as `application` whenever the field is absent. A buyer of API access, for instance through your gateway, needs `access_type` sent as `passthrough`, as in this Anthropic Python SDK call:

```python
client = anthropic.Anthropic()

profile = client.user_profiles.create(
    access_type="passthrough",
    external_user_details={"reference_id": "cust-8f2a1c", "country": "US"},
)

print(profile.id)
```